**Leftover style rules and readability**

Style rules that have become outdated, such as telling the model to drop grammar for brevity, are the thing to remove from a system prompt when Claude Opus 5.6's writing is hard to follow. Without them the model wrote more naturally in Anthropic's testing, and its text was easier to read. Make the edit for new conversations only, since changing a system prompt mid-conversation can fail the prefix check and return a 400 error.